The Flutter Video SDK lifecycle workflow in the Zoom plugin, a partner-built Claude plugin in Anthropic's knowledge-work-plugins GitHub repository, is a recommended order of execution for Flutter apps that integrate the Zoom Video SDK. It has six steps:

1. Initialize the SDK with `InitConfig`.
2. Register event listeners and app state handlers.
3. Join the session with a signed token.
4. Start audio, video and share flows through helpers.
5. Handle participant/session events and quality telemetry.
6. Leave the session and run cleanup.